**Who triggers an advisor consultation, and who writes the question?**

*I figured either my code or the executor composes a prompt for the advisor model in the Claude Messages API.*

Neither composes one. Once the advisor tool (type `advisor_20260301`, beta header `advisor-tool-2026-03-01`) is in your `tools` array, the executor, meaning the faster model doing the task, determines when to call it, as with any other tool. It does so by emitting a `server_tool_use` block whose `name` is `"advisor"` and whose `input` is empty. No question is written into that call. The division of labor is simple: timing comes from the executor, and context comes from the server, which gives the higher-intelligence advisor model the executor's transcript.